"Claude for Financial Services enables us to provide seamless, secure data exchange for our mutual clients within a trusted technology ecosystem," reads a quotation in Anthropic's case study on Chronograph, a portfolio monitoring platform for private equity investors. The same speaker named Anthropic's commitment to AI safety as the reason it is the partner Chronograph wants for long-term implementation of large language models. Both statements come from Charlie Tafoya, Chronograph's Co-Founder and CEO.